When a major customer is threatening to walk away over price, or when a renewal arrives as an ultimatum, one negotiation skill in the Claude marketplace describes itself as the one to load. These two cases appear among the examples its description gives. The skill in question is `what-if-the-tactician-built-this`, included in the What If the Tactician Built This plugin made by Lex from SigmaStudioz.